Organization webhooks are a beta part of the Claude Admin API, used with the `webhooks-2026-10-07` beta header. The `/v1/organizations/webhooks` endpoints register webhook endpoints for two event types. One is for when Anthropic restricts or bans one of your organization's user profiles, which identify your end customers, and the other is for when that restriction or ban ends. Contact your Anthropic account team to request access.